A game studio moves its chat-moderation service from an Azure VM to Container Apps. The code that fetched an identity token from `169.254.169.254` stops working, so the service can no longer reach the Claude API.

That address belongs to the Azure Instance Metadata Service (IMDS), which is not reachable on App Service, Functions, or Container Apps. Workload Identity Federation (WIF) still works there with a managed identity, through a different local token endpoint:

- URL: the value of the `IDENTITY_ENDPOINT` environment variable
- Header: `X-IDENTITY-HEADER`, set to the value of `IDENTITY_HEADER`
- Version: `api-version=2019-08-01`

The studio replaces the hardcoded address with `IDENTITY_ENDPOINT`, sends the new header, and changes the version from the VM value of `2018-02-01`. The Microsoft Entra ID token that comes back is then exchanged at `POST /v1/oauth/token` for a short-lived Anthropic access token.